Months ago, a pilot that linked Claude to a marina's mooring tools was taken down, and a new engineer is rebuilding it in the same spot in the cluster. Leftovers matter for a Claude Enterprise MCP tunnel: the setup component keeps a certificate authority (CA) that it finds in the namespace.

When the removed install's namespace remains, `kubectl create namespace mcp-tunnel` reports `AlreadyExists`. List the Secrets before dismissing the error:

```bash
kubectl -n mcp-tunnel get secrets
```

The error is harmless only if the list holds no Secret of the old install from before the connect token step. If such a Secret appears, choose another install name that contains `mcp-tunnel` and repeat the step there, creating the namespace and the `tunnel-connect` Secret. Should the first attempt have created `tunnel-connect` in the old namespace, delete that Secret.